Which project analytics type a Rust program receives from the Anthropic Rust SDK depends on the endpoint it reaches. `Page<BetaAnalyticsSessionProjectActivity>` comes from `GET /v1/organizations/analytics/projects`, through the shorter chain `analytics().projects()`. `Page<BetaAnalyticsProjectActivity>` comes from `GET /v1/organizations/analytics/apps/chat/projects`, through the longer chain `analytics().apps().chat().projects()`. Each chain begins at `client.beta().organization()`, is a beta API, and ends in a `list` method that accepts `ProjectListParams`.

```rust
// project_params: ProjectListParams -> Page<BetaAnalyticsSessionProjectActivity>
client.beta().organization().analytics().projects().list(project_params).await
```